Before your first call to a `/v1/compliance/*` endpoint, two things must be in place: the feature has to be enabled for your organization, and then you need a credential. The credential is either an Admin API key or a Compliance Access Key with scoped permissions. Claude Models on Google Cloud (Anthropic managed) and Claude Platform on AWS organizations are the exception and use platform credentials in place of these keys. Those steps set up the Claude Compliance API.